The **Customer use** setting of a linked organization on a cloud platform is something to verify through your Anthropic account team. It matters because accepting the Platform Zero Data Retention terms once, in an organization on the Claude API, covers only those organizations linked in the Verification Portal that have this setting and aren't HIPAA-ready. Ask the account team to check it for each cloud-platform organization.